At shift change in a bottling plant, the maintenance assistant must learn that line 3 is shut down, without losing the cached equipment manual at the start of its prompt. The plant runs Claude on Microsoft Foundry (hosted on Azure).

Appending a mid-conversation system message does this. It is a `role: "system"` entry placed in `messages` where the instruction starts to apply, so the top-level `system` field and the cached prefix stay untouched. On Azure-hosted Foundry it is available through the Messages API on six models: Claude Opus 5.5, Claude Opus 5, Claude Opus 4.8, Claude Sonnet 5.6, Claude Sonnet 5.5 and Claude Haiku 5.5.

One caution concerns Claude Sonnet 5.6. When a question asks for only a calculation's result, a system message with instructions or reference text right after it can lead to a wrong answer. That text should go before the question in the same user message.